**Q: A colleague insists refusals only matter for plain one-off Claude API requests. Our product leans on threads and compaction. Can we skip refusal handling there?**

No, your colleague is mistaken. On Claude Platform, a refusal (a request the model declined) can also reach code that uses batches, threads, compaction or Managed Agents. Anthropic documents how a refusal shows in each of those four, in the "Refusal responses" reference.

For your product, read the parts on threads and on compaction, and build the detection from what they describe. Should you later add batches or Managed Agents, the same reference covers them too. It also lists the fields of a refusal and explains when one arrives.